**Sidebar app (Zoom App type)**

A sidebar app is a Zoom App displayed as a panel alongside the meeting, as defined by the In-Meeting Apps guide of the Zoom plugin in Anthropic's `knowledge-work-plugins` repository. The guide gives it two key APIs, `getMeetingContext` and `shareApp`. Both are methods of `zoomSdk`, the object imported from `@zoom/appssdk`, and the guide's quick start calls them like this:

```javascript
const context = await zoomSdk.getMeetingContext();
await zoomSdk.shareApp();
```